**Q: Can a developer use `BETA_TRACING_ENDPOINT` to get around the collector we chose in Claude Code's managed settings?**

That depends on the version and on what you set. `BETA_TRACING_ENDPOINT` is where Claude Code exports logs and traces when detailed beta tracing is active. From v2.1.251 onward, Claude Code removes a developer's value for it whenever a managed setting decides where logs or traces go. Settings that count include a generic endpoint or credential, an endpoint or credential for logs or traces, and an `otelHeadersHelper`.

The gap to know about is metrics. If managed settings contain only a metrics endpoint or metrics credential, for instance `OTEL_EXPORTER_OTLP_METRICS_ENDPOINT`, the developer's `BETA_TRACING_ENDPOINT` stays in place.